A game developer in an airport lounge wants to change a setting in the coding session on his studio computer. He doesn't remember what the setting's key is called, and he has both a phone and a laptop browser at hand.

He reaches the session through Remote Control, which connects the Claude mobile app or claude.ai/code to Claude Code running on his own machine. The `/config` command depends on which one he picks. From the mobile app, running it with no argument lists the keys he can set, and passing `key=value` sets a setting:

```text
/config
/config key=value
```

Here `key` and `value` stand for a key from the list and the value he wants. On the web, `/config` opens **Settings > Code** instead, so the phone is the device for setting a key by command.